**Two of our activation attempts failed with no error code at all, one 400 and one 503. Same underlying problem?**

They are different. Both can come from the Admin API's activate request for a Google Cloud Storage bucket under Enterprise Frontier Safeguards customer-owned storage (beta), and neither has `error.details.error_code`, so go by the HTTP status.

The 400 is a refusal of your bucket's region, project number, or bucket name. Read the error's `message`, which says what to do.

The 503 means Anthropic was unable to run its check. Wait a few minutes and retry, and contact your Anthropic account team if it keeps happening. The request that attaches a bucket to a workspace can return the same codeless 503, and it gets the same handling.